**Q: My Common Room manager-report snapshot shows fewer sequence sends than actions, and a last action date from outside the week I asked about. Is something broken?**

No, both results follow from how the manager-report skill in the partner-built Common Room plugin defines these figures. Sequence sends per rep come from `records` by `["rep"]`, with `filters.repMetrics: ["recordsAddedToSep"]` and `sepDestinations` set to the sequence destinations (those named `addTo…Sequence`). The result counts distinct contacts, so it runs lower than an `actions` count.

The dates come from two per-rep values: `lastActiveAt`, the latest page view, and `lastActionedAt`, the latest action. Neither is limited to the query window, so either can fall outside the period being reported.